audit-xls, a skill included in the GL Reconciler plugin on the Claude marketplace, audits a spreadsheet for formula accuracy, errors and common mistakes. Its scope can be set at three levels: a selected range, a single sheet, or the entire model. The plugin's listing notes that the entire-model scope includes financial-model integrity checks, such as balance sheet balance (written there as "BS balance").